To save requests, a textile group's sync job skips any Slack channel whose last-changed time matches the previous run. Its copy of Claude's configuration for the mills slowly drifts out of date.

In the Claude Tag API (beta, Claude Enterprise organizations only), a channel's `updated_at` moves when a setting changes through the API, in claude.ai, or in Slack. Two changes can leave it where it was:

* **Bundle attachment:** Attaching or detaching a Claude Tag Bundle doesn't move the timestamp by itself.
* **Reply mode:** The timestamp might not move when a person changes the reply mode of a channel shared across workspaces of an Enterprise Grid.

An identical timestamp therefore isn't grounds to assume that nothing happened. The job should track attachments by checking where each Bundle is attached. For channels shared across the group's Grid workspaces, it should stop using `updated_at` to detect reply mode changes.